**Q: We reach Claude through a cloud provider. Were context editing and the memory tool available there at launch, and were they a finished release?**

Two cloud services had them at launch: Amazon Bedrock and Google Cloud's Vertex AI. When Anthropic announced the capabilities on September 29, 2025, they were also available natively on the Claude Developer Platform. Their status that day was public beta.

Context editing automatically clears stale tool calls and results from the context window, and the memory tool lets Claude keep information in files outside it. For getting started, Anthropic pointed developers to the documentation for each capability and to its cookbook.